**Q: My company pays for Claude, but the admin instructions I keep finding point to two different websites. Which one am I supposed to use?**

That depends on which kind of organization you have, because Claude has two. A Claude Console organization is for building with the Claude API, and its admins work in the Claude Console at https://platform.claude.com/settings/organization. A Claude Enterprise organization is for people using Claude apps such as claude.ai, and it is managed from Organization settings inside claude.ai, at https://claude.ai/admin-settings.

A quick test is to ask what the organization is used for. If developers are writing software that calls the API, go to the Claude Console. If staff are working with Claude in the apps, go to Organization settings in claude.ai.